# Timeline: From Page Load to Self-View in a CDN-Based Zoom Video SDK App

This sequence traces an app that loads the Zoom Video SDK for Web from Zoom's CDN, using the Zoom plugin's reference in `anthropics/knowledge-work-plugins`.

**Stage 1: the script loads.** Failure here shows up as "WebVideoSDK is not defined" or "ZoomVideo is not defined". One cause is an ad blocker stopping `source.zoom.us`. The answer is to allowlist the domain, or to use a permitted mirror or self-hosted fallback provided its version can be kept in sync.

**Stage 2: the app's ES module runs.** The same errors occur if the module executes ahead of the SDK script. A `waitForSDK()` helper, which resolves once the `WebVideoSDK` global exists, addresses this race.

```javascript
await waitForSDK();
const ZoomVideo = WebVideoSDK.default;
const client = ZoomVideo.createClient();
await client.init('en-US', 'Global', { patchJsMedia: true });
await client.join(topic, signature, userName, password);
const stream = client.getMediaStream();
```

**Stage 3: devices are chosen.** `await ZoomVideo.getDevices()` returns `cameras`, `microphones` and `speakers`. The stream reports current selections through `getActiveCamera()`, `getActiveMicrophone()` and `getActiveSpeaker()`, and changes them with `switchCamera(deviceId)`, `switchMicrophone(deviceId)` and `switchSpeaker(deviceId)`.

**Stage 4: self-view is adjusted.** `await stream.mirrorVideo(true)` mirrors the video, which suits the user's view of themselves, and `await stream.mirrorVideo(false)` removes the effect.

**Along the way: telemetry errors.** If the server sends COOP/COEP headers (`Cross-Origin-Opener-Policy` and `Cross-Origin-Embedder-Policy`), the console may show CORS errors for `log-external-gateway.zoom.us`. The reference says that these can be safely ignored, because the headers are only blocking telemetry requests and the SDK's functions are not affected.